Hikers planning a route should see the agent's advice on screen, while the app's elevation lookup shows up only in the developer's log. The first version handles both with the same code and displays neither properly.

In a Claude Managed Agents event stream, the two have different shapes. An `agent.message` event carries a list of blocks in `event.content`, and the words are in `block.text` of each block whose `type` is `"text"`. A call to a custom tool, meaning one that the app defines and runs, arrives as `agent.custom_tool_use` with `event.name` and `event.input`.

```python
import json

if event.type == "agent.message":
    for block in event.content:
        if block.type == "text":
            print(block.text, end="", flush=True)
elif event.type == "agent.custom_tool_use":
    print(f"\nCustom tool call: {event.name}")
    print(f"Input: {json.dumps(event.input)}")
```

The tool event also has `evaluated_permission`. The Python client checks it first, because it decides whether the client runs the lookup.